In Claude Platform's Access Transparency, the code `csae_report` identifies content that Anthropic preserved as evidence for a child safety (CSAE) report. Access Transparency publishes Anthropic's views and preservations of customer content on the Compliance API Activity Feed, and each event states its purpose in `reason_code`. This value describes preservation, meaning the content is kept beyond the standard retention window. The other preservation code is `policy_violation_investigation`.